A community forum has a script that places members' posts into request bodies so that Claude can summarize threads. Posts often begin with a mention such as `@maria`, and anyone could begin one with something that looks like a file path.

The script sends those bodies on stdin to the `ant` CLI, Anthropic's command-line tool for the Claude API. In a stdin body, a string that starts with `@` is an `@file` reference: `ant` replaces it with the contents of the local file it names. A post consisting of `@./notes.txt` would make `ant` send that file.

When a body can hold text the developer doesn't control, the script must escape a leading `@` in its strings. In JSON the escape is written `\\@`:

```json
{"role": "user", "content": "\\@maria thanks for the tip"}
```

The escaped string is treated as text with a literal leading `@`.